**I'm building a fake Claude server for tests. How should it simulate an overload mid-stream?** *My mock already replays normal Messages API streams. I want the failure case to look realistic too.*

Have the mock emit an `error` event among the other server-sent events (SSE), because a real Messages API stream can report overload that way. During periods of high usage, a stream might deliver this:

```sse
event: error
data: {"type": "error", "error": {"type": "overloaded_error", "message": "Overloaded"}}
```

Note the two `type` fields: the outer one is `error` and matches the SSE event name, and the nested one is `overloaded_error`. For your non-streaming fixtures, the same `overloaded_error` would normally correspond to an HTTP 529. Overload is only one example of the errors that the API might occasionally send in the event stream.